**Moving DevOps from passive monitoring to incident response**

A team that wants an agent to take an active part in its DevOps workflow can start from an example that watches GitHub Actions workflows and explains test failures in detail. The same example separates genuine failures from security restrictions. These abilities come from connecting Model Context Protocol (MCP) servers to an agent written with the Python package `claude_agent_sdk`. The Claude Cookbook describes the result as an autonomous observability system aimed at intelligent incident response, in its Observability Agent notebook of September 12, 2025.